Booking.com's plugin for Claude takes accommodation requests written as a prompt, according to its listing in the Claude marketplace. The listing gives two examples of the range of stays a user can ask for: "a pet-friendly beach house in Miami" and "a sleek 5-star hotel near the Eiffel Tower". It also says the results can be filtered by what matters most to the user, and it names price, ratings and facilities as examples of such criteria.